**Linear in the Claude Marketplace**

Linear appears among the agents and products in the Claude Marketplace. Its listing places it in the category "Product development system" and marks it "Powered by Claude." The tagline under its name reads "The product development system for teams and agents." The longer description says who the product is for: engineering, product, and design teams that plan and build software together.

Claude's part comes through Linear Agent. According to the listing, Claude in Linear Agent lets teams build using context from four places: their issues, their projects, their documents, and their connected tools. This is material that belongs to the team's own work, and two of the listed capabilities show how a team would use Linear with it.

The first capability is headed "Move from issue to implementation." The listing says that a team can start coding work on well-defined issues and then review the resulting changes. The wording includes two qualifiers. The issues it names are well-defined ones, and the step after the coding work is a review of what changed.

The second is headed "Find answers quickly." Here the listing says that users can ask questions about ongoing work and receive answers grounded in their team's workspace. A designer who wants to know where a project stands, or an engineer who wants to know what is in progress, is the kind of user this entry addresses.

Both descriptions are the listing's own claims about Linear. One concerns producing code changes from an issue, and the other concerns getting information about work that is under way.